The stop reason `schema_enforcement_failed` marks a Claude Messages API response whose output doesn't match the schema that the developer supplied. It occurs rarely. Handling has two parts: throw the response away, and execute none of the tool calls inside it. The value arrives in `stop_reason`, the field that explains why generation ended, so it comes on a successful response and not as a request error.